Extending what Claude can do by connecting it to external tools and functions is illustrated in three notebooks in anthropics/claude-cookbooks. For SQL queries there is `misc/how_to_make_sql_queries.ipynb`, which sits in the `misc` folder. The `tool_use` folder holds the other two: `calculator_tool.ipynb` for integrating a calculator and `customer_service_agent.ipynb` for a customer service agent. The Claude Cookbooks README files all three under Tool Use and Integration.